**Q: A colleague told me that for fourth graders with no assessment data, the `k12-lesson-differentiation` skill treats fluency, not decoding accuracy, as the likely problem. Is she right?**

She is. For grades 3–5 without formative data, the English language arts reference of Anthropic's `k12-lesson-differentiation` skill sets the default below-level profile as a "fluency ceiling," which it describes as adequate decoding accuracy with low automaticity. Claude is told to prioritize fluency-supporting structures, namely read-aloud permission and partner/echo reading, alongside comprehension scaffolds. Vocabulary pre-teaching is named as the second lever. This profile is only a default for when no diagnostic data, such as oral reading fluency scores or running records, is available.